**Annotated trace: one consultation with a Claude Opus 5.6 advisor**

The agent below runs on `claude-sonnet-5-6` in Claude Managed Agents (beta), with `"advisor": {"type": "enabled", "model": "claude-opus-5-6"}` in its `multiagent` block. Midway through a turn it asks the advisor for guidance, and the client observes this typical sequence:

```text
session.thread_created             agent_name: anthropic.advisor
session.thread_status_running      agent_name: anthropic.advisor
agent.thread_message_received      from_agent_name: anthropic.advisor
                                   content: [{"type": "redacted"}]
session.thread_status_idle         stop_reason: end_turn
session.thread_status_terminated   agent_name: anthropic.advisor
```

*The third event looks empty but is not a failure.* Claude Opus 5.6 is a redacted advisor. The agent has read the advice in full server-side, and the client is shown a placeholder. Fetching the message another way does not help, because every client surface shows the same block.

*The outcome was predictable from the model.* Delivery follows the result variant that the model uses with the Messages API advisor tool. Redacted results there mean a redacted block here, and plaintext results there mean readable text content here. A plaintext advisor such as `claude-opus-4-8` is valid only when the agent's own model is `claude-opus-4-8` or below. Agents on Claude Sonnet 5.5 and later pair only with redacted advisors, so this agent has no readable option.

*Something is absent in both variants.* No event carries the advisor's thinking, even when the advice itself is plaintext.

*The placeholder cannot be replayed.* A tool that copies observed content into new events has to skip it. Clients may not send `redacted` blocks, and an event that includes one fails with a 400.

The order can also vary: the delivery may come after the idle and terminated events.